**Looking for an expiry date in the response**

A developer who wants to know when an attestation runs out will not find a date in Security posture results from the Claude Compliance API. Where an end date was saved, it is the `review_date` of the attestation activity, and the attestation stops applying at 00:00 UTC that day. For the present moment, the response gives one field to rely on: a value of `in_force`, or `null` on a manual control, means in effect, and `review_due` means the end date has come. That field is `state`, inside `attestation`.